**Q: Quick sanity check before I run this: DELETE on `/phone/shared_line_groups/{slgId}/phone_numbers` removes just one number from my Zoom Phone group, yes?**

No, that call unassigns all of the shared line group's phone numbers. The Zoom Phone API inventory in the partner-built Zoom plugin for Claude summarizes `deletePhoneNumbersSLG` as "Unassign all phone numbers". To unassign just one, add its `phoneNumberId` to the path:

```
POST   /phone/shared_line_groups/{slgId}/phone_numbers                   assignPhoneNumbersSLG
DELETE /phone/shared_line_groups/{slgId}/phone_numbers                   deletePhoneNumbersSLG
DELETE /phone/shared_line_groups/{slgId}/phone_numbers/{phoneNumberId}   deleteAPhoneNumberSLG
```

The single-number operation is `deleteAPhoneNumberSLG`, whose ID looks very similar to the all-numbers one. Assigning phone numbers to the group is done with POST on the `phone_numbers` path, through `assignPhoneNumbersSLG`.